An Agent Skill on Claude Platform is a directory whose main instructions sit in `SKILL.md`, and it can carry three kinds of extra material alongside that file. Instructions are further Markdown files, such as `FORMS.md` or `REFERENCE.md`, holding specialized guidance and workflows. Code means executable scripts like `fill_form.py` or `validate.py`, which Claude runs using bash. Resources are reference materials, for example database schemas, API documentation, templates or examples.